**Building the review crew with its tools in the cloud sandbox**

Anyone who wants the pull request review crew built natively on Claude Managed Agents, so that each step's tools sit in the cloud sandbox, needs something other than the adapter in the pr-review-crew quickstart. That adapter puts the model loop on Managed Agents but leaves the tools in your job. For the native build of the same steps, the quickstart's README points to the file `managed_agents/CMA_review_pull_requests.ipynb` in claude-cookbooks, a notebook titled "Unblocking Code Review with Claude Managed Agents".